# Worked example: keeping an existing telemetry collector after adopting the Claude apps gateway

A platform team already collects Claude Code telemetry. Each laptop sets `OTEL_EXPORTER_OTLP_ENDPOINT` to the team's OpenTelemetry collector. The team then deploys the Claude apps gateway, a self-hosted service between Claude Code and the model provider, and developers sign in with `/login`.

**What happens first.** Data from those sessions stops arriving at the collector. A CLI session signed in through `/login` sends its OTLP/HTTP exports to the gateway and passes over the locally set endpoint. The gateway forwards what it receives to the destinations under `telemetry.forward_to`. The team has configured none, and for a signal without a destination the gateway accepts the export and throws it away.

**Two ways to restore the flow.**

- *Relay through the gateway.* Add the collector as a `forward_to` destination. The path becomes CLI, then gateway, then collector.
- *Skip the relay.* Name the collector as the endpoint in a gateway policy. Signed-in CLI sessions under that policy then export to the collector itself.

The team picks the relay and lists its collector under `telemetry.forward_to`.

**The Claude Desktop case.** Some developers also use Claude Desktop connected to the gateway, and its embedded Claude Code sessions follow a different rule. There, the CLI exports to the configured `OTEL_EXPORTER_OTLP_ENDPOINT`. If that value is the team's collector, the exports go there with no gateway session token attached. The CLI adds the token only when the endpoint points at the gateway itself.